Should a tool loop strip out the `thinking` blocks that Claude Sonnet 5.5 returns once thinking is off? No. Pass them back unchanged along with the rest of the turn. The blocks aren't up-front reasoning, since the model does none in this mode. They hold summary text for the brief notes written between one tool call and the next, known as progress updates. On the Claude API, the setting that produces this pattern is `"thinking": {"type": "between_tools"}`.